**Knowing before an update whether a private CA will still be accepted**

Two things mark a private root or intermediate certificate as safe for Claude Desktop 19.28495.1 or later on 3P (third-party inference), where the agent (the Claude Code engine behind sessions) can refuse unsuitable certificates. The certificate must show `CA:TRUE`, and if it has an extended key usage, that must include `TLS Web Server Authentication`. Inspect every such certificate in the chain ahead of the update, one at a time, each saved alone as a PEM file named `corp-ca.pem`. OpenSSL displays both values:

```bash
openssl x509 -in corp-ca.pem -noout -text
```